Help-desk agents at a home-appliance retailer keep getting the ticket "my teammate has this Claude add-on and I don't." A developer is building a lookup panel that shows who has access to any given one.

With the Plugins API, available to Claude Enterprise organizations only, the right read depends on who owns the plugin:

```http
GET /v1/organizations/plugins/{plugin_id}/installation_settings
GET /v1/organizations/plugins/{plugin_id}/shares
```

For an organization-owned plugin, the first call returns its installation settings, which say who can use it. For a plugin that belongs to a member, the second call returns who that member has shared it with. Both accept an Enterprise Admin API key with `read:plugins`.

The panel can display shares but cannot fix them. Shares are read-only in the Plugins API, so no request adds or removes a recipient on a member's own plugin.